**Q: I sign in to Claude Desktop with an API key and never chose a model. It used to default to the newest one, and now it doesn't seem to. Why?**

The default changed. Among its third-party (3P) changes, Claude Desktop v18.57950.1 (2026-12-08) changed the default model with a Claude API key or Console sign-in. It matches Claude Code in the terminal instead of the newest model.

Only the default moved. A model that you picked yourself was unchanged, and so was an administrator's model list. Because you never chose a model, the new default applies to you, and you can pick a model if you want a specific one.